**Two roles for Claude at Omni: running the product and writing its code**

Omni's account of its analytics platform gives Claude two separate jobs, and the claims attached to each are worth keeping apart.

| | Claude in the product | Claude in development |
|---|---|---|
| What is used | Claude models | Claude Code |
| Role | Powering Omni's agentic harness for analytics | Writing the platform's code |
| Omni's claim | The harness is tailored for Claude models and is the best one for analytics | 99% of the platform's code was written using Claude Code |

The first role concerns the finished system. An agentic harness is the layer of software that equips a model with tools and coordinates its steps, and Omni says it shaped this layer for Claude models, which also power it. The word "best" is Omni's description of its own work.

The second role concerns how the software was made. By Omni's count, Claude Code, the coding tool from Anthropic, was used to write 99% of the code in the platform.

Chris Merrick, who cofounded Omni and serves as its CTO, spoke about this work in a recorded Code with Claude session. In it he showed how Omni architects its multi-agent system (one in which several agents divide the work), how it approaches the design and sizing of its tools, and how it evaluates effectiveness.